# Choosing a platform package in the Anthropic Go SDK

A Go application that reaches Claude through a cloud platform imports a subpackage of `github.com/anthropics/anthropic-sdk-go/v2`. AWS and Google Cloud each have two packages, so the name of the cloud alone does not settle the choice.

| Where Claude is used | Package under `.../v2/` | Entry point | Status |
|---|---|---|---|
| Claude Models on Google Cloud (Google managed) | `vertex` | `vertex.WithGoogleAuth(ctx, region, projectID)` or `vertex.WithCredentials(ctx, region, projectID, creds)` | |
| Claude Models on Google Cloud (Anthropic managed) | `googlecloud` | `googlecloud.NewClient(ctx, cfg)` | Beta |
| Amazon Bedrock, `bedrock-mantle` endpoint | `bedrock` | `bedrock.NewMantleClient` | |
| Amazon Bedrock, `bedrock-runtime` endpoint | `bedrock` | `bedrock.WithLoadDefaultConfig(ctx)` or `bedrock.WithConfig(cfg)` | |
| Claude Platform on AWS | `aws` | `anthropicaws.NewClient(ctx, cfg)` | Beta |
| Microsoft Foundry | `foundry` | `foundry.NewClient(cfg)` | |

**On Google Cloud,** ask who manages the offering. Google managed means `vertex`. Anthropic managed means `googlecloud`, configured with a `googlecloud.ClientConfig` whose `WorkspaceID` can instead come from `ANTHROPIC_GOOGLE_CLOUD_WORKSPACE_ID`.

**On AWS,** first separate Amazon Bedrock from Claude Platform on AWS. For Bedrock the endpoint decides: `bedrock-mantle` streams over SSE (server-sent events), and `bedrock-runtime` serves the `InvokeModel` API. Claude Platform on AWS is imported under the alias `anthropicaws`, takes an `anthropicaws.ClientConfig`, and gets its workspace from the `WorkspaceID` field or the `ANTHROPIC_AWS_WORKSPACE_ID` environment variable.

**On Microsoft Foundry,** pass a `foundry.ClientConfig` with `Resource` and `APIKey` set, or with `AzureADTokenProvider` in place of the key for Microsoft Entra ID. The environment variables `ANTHROPIC_FOUNDRY_API_KEY` and `ANTHROPIC_FOUNDRY_RESOURCE` are the alternative to setting the key and resource in code.